**Q: I'm new to this. Why does the daily-brief quickstart in claude-quickstarts want my Slack user ID and GitHub username in its preferences file?**

They let the agent recognize you in what it reads. The daily-brief quickstart is a scheduled Claude Managed Agents agent that posts a weekday brief to Slack, and the Reader part of its example preferences file holds the reader's name, Slack user ID and GitHub login. The agent uses these to find pull requests waiting on you and threads you already answered.

Reader also states what you act on. The template's line is: "What you act on: reviews and decisions waiting on you, incidents and their follow-ups, people who are blocked." The ID `U0456789123` and login `your-login` shown there are placeholders.